After an Owner revokes a setup token for a Claude Enterprise MCP tunnel, whatever certificate authority (CA) that token added is still there. To account for each one, collect a CA fingerprint from all installs of the tunnel. Stopped installs count, and so do installs sharing a cluster or host. Hosts added later run on the first host's CA, and a forward proxy's CA isn't expected to appear. Repeat this per token, with the Owner matching the results against the **Certificates** list on the tunnel's page.